To show progress, a developer of a tabletop board-game rules referee on Claude Opus 5.5 ran the old code under one eval configuration and the repaired code under another. The repair removed a reminder that was injected each turn and stripped afterwards. Now nobody can say which change moved the numbers.

Stripping a reminder edits history, which invalidates later `thinking` blocks under preserved thinking, the Claude API's check that replayed reasoning matches the conversation that produced it. The three-arm eval protocol holds the setting steady across its two measured runs. Arm 2 and Arm 3 both have `drop_block` set in the eval runner's configuration, so mismatched reasoning is dropped instead of failing the request, and both use the same frozen inputs. The harness is what differs: Arm 2 runs it before the fixes, Arm 3 after. Arm 1 is the eval's existing score.